**New thread after compaction knows nothing about the conversation, and no error appeared**

*Strange one! I rolled a long Claude API message thread over to a fresh thread after threshold compaction. The request succeeded, but all the history is gone. What happened?*

Most likely you seeded it with an empty block. The `compaction` block that threshold compaction (beta, `compact_20260112` edit) returns normally holds a summary, but its `content` is `null` when no summary was written. The API skips a null block without complaint, so a thread created from one starts with none of the earlier conversation. Always test `content` first, and never create a thread when it is `null`. The behavior differs under the `compact-2026-09-04` beta header: there, the same request fails with a 400 error instead of passing silently.